# Reference: Linked billing models by family, and when the beta header applies

A product that calls several Claude models needs to know which of its requests can use Linked billing. With this Claude Platform feature, a product's customers pay for their Claude usage in that product via their own Claude organization, after the developer has done a one-time setup of an OAuth app in the Claude Console.

## Supported model IDs

| Family | IDs |
|---|---|
| Fable | `claude-fable-5-2`, `claude-fable-5-1`, `claude-fable-5` |
| Mythos | `claude-mythos-5-2`, `claude-mythos-5-1`, `claude-mythos-5`, `claude-mythos-preview` |
| Opus | `claude-opus-5-6`, `claude-opus-5-5`, `claude-opus-5`, `claude-opus-4-8`, `claude-opus-4-7`, `claude-opus-4-6`, `claude-opus-4-5-20251101` |
| Sonnet | `claude-sonnet-5-6`, `claude-sonnet-5-5`, `claude-sonnet-5`, `claude-sonnet-4-6` |
| Haiku | `claude-haiku-5-5`, `claude-haiku-4-5-20251001` |

The table holds 20 IDs. Two of them end in a date: `claude-opus-4-5-20251101` and `claude-haiku-4-5-20251001`.

## The beta header

Availability on the Claude API is beta, and the beta header value is:

```
user-profiles-billing-2026-10-01
```

The header requirement depends on what a request contains. A request that sends `billing_policy` needs the header, and a request without `billing_policy` does not.

## Applying both checks

Consider a research assistant with two code paths. One drafts reports with `claude-sonnet-5-5` and sends `billing_policy`. The model is in the Sonnet row, so it is supported, and this path must include `user-profiles-billing-2026-10-01`. The other path runs an internal nightly job on `claude-haiku-4-5-20251001` and never sends `billing_policy`, so it can leave that header out. Neither check replaces the Console setup, which has to be in place before the first customer can link.